**I assumed I'd write my question first and attach the picture afterward, like an email. Is that how Anthropic's example arranges an image request to Claude?**

Anthropic's example goes the other way round. In the Claude Cookbook tutorial on passing images to the Claude API (published March 3, 2024), the image block is the first item in the user message's `content` list, and the text block with the instruction follows it. Both of the tutorial's Python examples use that order:

```python
"content": [
    {
        "type": "image",
        "source": {"type": "base64", "media_type": "image/jpeg", "data": IMAGE_DATA},
    },
    {"type": "text", "text": "Describe this image in two sentences."},
]
```

Here `IMAGE_DATA` is the base64-encoded JPEG as a string. The image and the instruction sit in one user message as two separate blocks, and the image is not embedded in the text.